**I've used KiCad for years. With the PCB Checker for KiCad plugin, I assume Claude applies some rule set of its own to my board instead of KiCad's checks. Is that right?**

No, the listing describes it differently. The Claude marketplace page for PCB Checker for KiCad says that Claude "runs KiCad's own rule checks, tells you what to fix and where." The checks are therefore the ones that belong to KiCad. Claude's described role is to run them and then report two things to the user: what needs fixing, and where the problem is. The listing presents this as a step to take on a PCB or schematic before ordering the circuit board.